"Will it come back, and can I fix it?" Two car dealerships put that question to the vendor of their showroom chat assistant. For the first dealership, some replies still arrive. The vendor's developer needs an accurate answer for each.

Both dealerships have Claude Platform user profiles (per-customer records whose IDs ride on inference requests), and Anthropic has opened an action on each. The `type` of each entry in `enforcement_actions` gives the answer.

The first shows `restriction`. A restriction limits how Anthropic serves that end customer until it ends, which explains why some requests might still succeed in the meantime.

The second shows `ban`. Where the ban applies, Anthropic has stopped serving the end customer and doesn't plan to resume there. A ban carries no end date, and the dealership can't clear it.